# Decision guide: where system-level guidance goes in Claude Managed Agents

Claude Managed Agents (beta, header `managed-agents-2026-04-01`) offers two places for system-level instructions: the `system` field on the agent definition and the `system.message` event sent to a session. The questions below help choose between them.

**Is this the agent's top-level system prompt?** Put it in the agent definition's `system` field. C# and Go call that field `System`, and Ruby calls it `system_`.

**Did the need arise partway through a session?** Send a `system.message` event. It exists for updated guidance mid-session, such as a switch to a different persona, revised constraints, or context that your application fetched at runtime.

**Do you expect the event to swap out the original prompt?** It won't. The server adds the content to the session's system context as a `role: "system"` turn, and the prompt from the agent definition remains.

**Is the guidance meant for one turn only?** Take the duration into account before sending. The privileged context in a `system.message` covers the accompanying turn and all later ones.

**Does the agent's primary model support mid-conversation system injection?** If not, the event is unavailable: the API answers with the validation error `model_does_not_support_mid_conversation_system`.

**Is the target a subagent?** A `system.message` lands on the primary thread only. For the same reason, the API's support check looks at the primary model and skips the models that subagents use.